**When a slow hook cannot keep an agent from stopping**

An agent or subagent that is finishing its work is not held up by a Claude Agent SDK callback that misses its deadline. Claude Code treats the late callback as undecided, which has the effect of allowing the stop, while still honoring whatever the event's other hooks decided. Versions of Claude Code older than v2.1.273 marked the run as failed and dropped those other decisions. This handling belongs to the `Stop` event and the `SubagentStop` event.